# Troubleshooting Claude Code after the July 7–9, 2026 releases

Run `claude --version` first, then match the symptom.

**Startup on Bedrock stalls for minutes.** Check whether you use an `awsCredentialExport` helper on a network with restricted egress. That combination caused a multi-minute startup hang, which Claude Code 2.1.206 (July 9, 2026) fixed. Update if your version is older.

**An MCP server you configured will not register.** Look at its name. Version 2.1.205 (July 8, 2026) reserved "Claude Browser" alongside "Claude Preview", ahead of a pane rename in Claude Desktop. User-configured MCP (Model Context Protocol) servers lost the ability to register under either name, so choose a different one.

**The left arrow no longer exits a detail view.** This was an intentional change in 2.1.203 (July 7, 2026) for the background tasks, diff and workflow detail views. Press Esc.

**The "claude command missing or broken" warning stopped appearing at startup.** Its absence does not show that the problem is gone. Version 2.1.203 removed these warnings from startup and placed them in `/doctor` and `/status`.

**A grey ⏸ badge is in the footer.** Nothing has failed. Version 2.1.203 added the badge to indicate manual permission mode.

**A warning says your login is about to expire.** Re-authenticate before background sessions get interrupted. The warning also dates from 2.1.203.

**The setup seems wrong and the cause is unclear.** Run `/doctor` or its alias `/checkup`. Version 2.1.205 turned it into a full setup checkup that can both diagnose and fix issues, and 2.1.206 added a proposal to trim checked-in `CLAUDE.md` files of content Claude could derive from the codebase.